Mei wants to contribute to the rebuilt inspection tool for the Model Context Protocol (MCP). Her first idea is to write protocol-handling code inside the browser interface, then copy it into the command-line version and again into the terminal version.

MCP Inspector V2 has a layer intended for that common code: Inspector Core. It is a new shared-code architecture that provides common MCP and protocol interfaces for all Inspector front-ends. The Web Inspector UI, the CLI Inspector and the TUI Inspector (a terminal UI) all rely on it, and its purpose is to maximize code reuse among them. Mei's protocol logic fits in Inspector Core, in the `modelcontextprotocol/inspector` repository, instead of in three copies. The Working Group charter adopted on 2026-04-11 listed the Inspector Core architecture as In Progress, with Bob Dickinson as owner.